**Q: Experienced dev, confused. I put `cache_control` on the big static block itself, not on the small dynamic line above it that prints the time. Shouldn't Claude cache just the marked block?**

A `cache_control` marker doesn't isolate a block. In Claude API prompt caching it is a breakpoint, and the cache key comes from all rendered bytes up to it, including your dynamic line. If a timestamp is interpolated into the system prompt header, everything after it is uncacheable regardless of markers.

The requirement is physical: stable content must precede volatile content in the rendered prompt, which runs `tools` -> `system` -> `messages`. Remove the timestamp from the header or move it to the very end of the prompt, so the static block comes first and its prefix stays byte-identical between requests.